**Hi! Claude's code execution tool created some files, the turn paused, I continued it, and now they're gone. What's the minimum Python change to keep them?**

Carry the container ID forward. A container is where the tools ran, and a Claude Messages API continuation after `pause_turn` that omits its ID starts a new container, so files from earlier in the turn are lost. With the Anthropic Python SDK, read the ID from the paused response and pass it on the next call:

```python
messages.append({"role": "assistant", "content": response.content})
if response.container:
    container_id = response.container.id

response = client.messages.create(
    model="claude-opus-5-6",
    max_tokens=4096,
    messages=messages,
    tools=tools,
    container=container_id,
)
```

Set `container_id = None` before the first request so the variable exists when no container comes back. If the request enables Resumable Messages (beta), continue with the resumption token.